"Transcript" has a specific meaning in the Compliance API session endpoints, which serve Claude Enterprise organizations. It is the ordered record of one session, and a session is a single conversation with Claude. The record holds the prompts the user wrote, the responses the assistant gave, and the tool calls made in that conversation along with their results. Tool activity is therefore part of a transcript, next to the text that the user and Claude exchanged.